**Q: It sounds like CodeRabbit treats the plan as a checkpoint for quality, ahead of code review. Is that a fair reading?**

That's fair. David Loker, CodeRabbit's VP of AI, called the company's Claude-based system a team-wide planning system in which "the plan itself becomes a quality gate." He claimed that when the plan is really good upfront, the downstream effect is very pronounced and teams end up with a lot better code. Anthropic's May 27, 2026 article on CodeRabbit made a related point: in an AI-native coding workflow, many decisions that used to surface during code review are now made earlier, in the planning layer.